**Q: Do I need to learn the skill file format before I can make my own slash command in Claude Code?**

You don't have to author it yourself. Describe the skill in ordinary language using the pattern `make me a /[name] skill that [steps]`, and Claude Code writes the file. For example:

```
> make me a /ship skill that runs the tests, runs the linter, looks at git diff, and drafts a conventional-commit message — then shows me the message without committing
```

In response to that request, Claude Code creates a `SKILL.md` file in `.claude/skills/ship/`, which defines the `/ship` command. No configuration is required to create a skill this way.